The ecosystem test runner of the Anthropic SDK for TypeScript overrides the SDK's own dependencies in each project's temp copy. It does this between its two install steps, which are the frozen install from the project's lockfile and the addition of the SDK tarball. The override goes into the temp copy's `package.json` and points to tarballs of the copies in the repo's `node_modules`. Every project therefore gets the versions that the root `pnpm-lock.yaml` pins.